Pass rates, timing and token usage, reported for each configuration in a skill test, give the quantitative comparison that a user reviews after the runs. The same summary comes with breakdowns for each individual eval and with the analyst observations. In the eval viewer used by the skill-creator skill from Anthropic's claude-plugins-official GitHub repository, these statistics are found on the tab named "Benchmark".